Lena rolled out a hook, a command Claude Code runs before file edits, from the Enterprise Admin Console. She is now messaging sixty engineers for screenshots of `/status`, which shows only one computer.

Her own OpenTelemetry collector can show every computer that sends telemetry. First she fills in **OTLP endpoint** on the console's **Telemetry & updates** page. Then she adds this entry to the JSON on the **Claude Code** page, beside `hooks`:

```json
{
  "env": {
    "OTEL_RESOURCE_INCLUDE_HOST": "1"
  }
}
```

The entry makes the data include the computer's name, which Claude Code doesn't send to Anthropic. Each session then sends log events about settings and hooks to her collector. Versions before Claude Code 2.1.336 ignore console hooks and leave out the computer's name, and a session that sends nothing doesn't appear.